A QA automation startup has Claude produce large test suites for customers' web apps. Its incident log shows three recurring failures: suites too big to fit in one response, generations that run out of time, and output that breaks off partway through a sentence or partway through a tool call that writes a test file.

All three match what Resumable Messages, a beta Claude API feature, is designed for. It suits turns that need more output than a single request permits, turns that need more time than a single request permits, and long responses that halt mid-sentence or mid-tool-call. The API can pause such a turn and return a resumption token, and a follow-up request with that token continues the same work.

The startup sends the beta header `resumption-2026-10-08` and `"resumption": {"type": "enabled"}` on a supported model such as `claude-sonnet-5-6`. Short responses might not receive a token.